Working on a Ruby service that drafts property listings, Oren has started a little module of his own that holds names for Claude models, so that he can refer to a model by a Ruby constant when he sends a request.

The Anthropic SDK for Ruby already supplies such constants. The `model` argument of `messages.create`, which selects the Claude model that answers, can be given as a constant under the `Anthropic::Model` namespace. One example is `Anthropic::Model::CLAUDE_OPUS_5_6`:

```ruby
require "bundler/setup"
require "anthropic"

anthropic = Anthropic::Client.new

message = anthropic.messages.create(
  max_tokens: 1024,
  messages: [{role: "user", content: "Hello, Claude"}],
  model: Anthropic::Model::CLAUDE_OPUS_5_6
)
```

Oren drops his home-made module and passes the SDK's constant directly as `model`.